Elena, a graduate student, is studying the recorded output of a notebook that grades a hundred answers from a retrieval-based question-answering system. About seventy questions in, an error line appears, and she wonders whether the whole run broke at that point.

The notebook is the Claude Cookbook guide "Retrieval augmented generation", published July 2, 2024. Its end-to-end evaluation was recorded with Claude 3 Haiku generating answers and Claude 3.5 Sonnet as the judge, which returned verdicts in XML-style tags such as `<is_correct>`. On one question the run logged:

```
ERROR:root:XML parsing error: mismatched tag: line 3, column 601
```

The evaluation did not stop. It reported "Processed 70/100 questions. Current Accuracy: 0.8000" and continued with the remaining questions, so Elena can keep reading the verdicts that follow as part of the same run.